**Finding out what Claude did during a workflow**

Debugging Claude's activity on GitHub starts with a full execution trace, and one is available for the run in question. A developer trying to understand the steps Claude took opens that run and reads through its output. The place where the trace is kept, for Claude Code Action (`anthropics/claude-code-action`), is the GitHub Action log for Claude's run.